**Turning plain-language questions into SQL with Claude**

Someone who wants Claude to write SQL from a natural language question can give it the database schema as context, the method of the March 2024 Claude Cookbook recipe "How to make SQL queries with Claude". A different route combines retrieval-augmented generation (RAG), chain-of-thought and self-improvement techniques. That combination appears in the Cookbook's September 2024 recipe, "Text to SQL with Claude".